An agent built on the Claude API usually pays for tokens that change nothing in its output: page boilerplate, oversized images, unused tool definitions, stale tool results. Removing them seldom hurts quality, although not every method saved money when Anthropic measured it. To shrink what enters a request, a developer can use web fetch dynamic filtering, image resizing, deferred loading behind tool search, or programmatic tool calling; together these are called input trimming. To limit accumulated history, there are context editing and automatic compaction, which make up the context lifecycle group.